`/law-student:bar-prep-questions`, a skill in Anthropic's claude-for-legal law-student plugin, tells Claude to track a student's misses on bar practice questions as a running tally along three lines: subject, sub-topic and wrong-answer trap. When a session ends, Claude is to point out any pattern and propose drilling it. The skill's own example reads: "You missed 3 of 5 Evidence questions, all on hearsay exceptions. That's a pattern. Let's drill hearsay specifically."